Starting a Teams chat or sending a Teams message through Claude's Microsoft 365 connector depends on permissions that the organization's Microsoft Entra tenant approved. A Microsoft Entra administrator who wants to withdraw that approval can revoke them, just as with the connector's other approved permissions. Three are involved for these Teams actions: `Chat.Create`, `ChannelMessage.Send`, and `ChatMessage.Send`.